An operations director is drafting a three-year tooling plan. Her company's internal research assistant runs on Claude Fable 5 under an offer where prompts and completions are not stored, and her draft lists that setup as fixed for the whole period.

The plan should mark it as temporary and subject to change. The offer is the transitional zero data retention (ZDR) arrangement for Claude Fable 5.2, Fable 5.1, and Fable 5, given to eligible customers for their own internal business applications. Anthropic may modify or withdraw this arrangement, including in response to misuse.

It is also available only for a limited time, as a transition to Enterprise Frontier Safeguards (EFS). EFS combines automated safety monitoring with the option to keep retained monitoring data in cloud infrastructure the customer controls, and it rolls out in phases beginning in Fall 2026. The standard policy for these models is retention for at least 30 days.